# Input Present or Input Missing: Fallbacks in the S&P Global Corp Dev Tear Sheet

A Corporate Development (Corp Dev) tear sheet is an acquisition-target profile generated by S&P Global's tear-sheet skill from S&P Capital IQ data. The skill's reference tells Claude what to do both when an input exists and when it does not. In the table, EV is enterprise value and NTM is next twelve months.

| Input | When present | When missing |
|---|---|---|
| Acquirer's name | Strategic Fit Analysis is tailored to that acquirer | It is written generically but still analytically |
| Separately reported R&D expense | The figure fills the R&D row | The row reads "Not separately disclosed", not "N/A" |
| User-provided comparable companies | Each has its own column in the trading multiples table | The competitors tool identifies 3-5 public peers |
| Peer multiples | Company, peers and peer median are compared on EV/Revenue (NTM), EV/EBITDA (NTM), revenue growth % and EBITDA margin % | The company's own multiples appear, with selected peer names below the table |
| Recent deals among peers or in the sub-sector | A table shows Date, Target, Acquirer, EV ($M), EV/Rev and EV/EBITDA | A note states "Precedent transaction data not available from data source" |

With or without a named acquirer, the fit analysis still joins relationship data to the business overview. The R&D wording matters because non-disclosure hints that the spending may be embedded in cost of goods sold (COGS) or SG&A overhead. Peer context is treated as essential, since a target can be judged cheap or rich only relative to its peer set. Available deals are framed as context: "Recent transactions in [sub-sector] have valued targets at X–Yx revenue." Precedent multiples are never to be invented, and the gap is never to be omitted silently.